After a merger, a retailer is retiring its old Slack workspace, and the systems manager wants everything Claude stored for it cleared in one step rather than channel by channel.

With Claude Tag, Claude working in Slack on Team and Enterprise plans, the largest deletion control is disconnecting the workspace. The `Disconnect` control is under `Connected workspaces` on the `General` tab of the Slack page in Claude Tag's admin settings, and disconnecting is Owner-only, even on Enterprise. It deletes the workspace's Claude Tag data: sessions and transcripts, memory, channel routines, published artifacts, scopes (the places where settings apply), and members' account links.

Disconnecting doesn't reach the pages, tickets and pull requests that Claude Tag created in connected tools. Those live in the tools themselves, so the manager has to clean them up there, for example the pull requests in GitHub.